**History already starts with a signed summary block. Will `compact_20260112` still kick in when it grows long again?**

It won't. `compact_20260112` is threshold compaction, and it can't run on a Claude Messages API request that carries a signed `compaction` block. That signed block is what on-demand compaction (beta, header `compact-2026-09-04`) returns: a readable summary plus a signature, which you send first in `messages` from then on.

Because the block stays at the front of your history, your code has to watch the size. A compaction request with `"compaction": {"type": "summarize"}` can be sent after any completed turn, so compare your token estimate with a limit below the model's context window. Later requests should carry exactly one block, the newest.